The manager-report skill in the Common Room plugin sets two rules for how Claude reports sends. By default, Claude reports sequence sends, meaning contacts sent to destinations named `addTo…Sequence`, unless the manager asks for something else. Claude also never adds sequence numbers to CRM numbers, which come from `exportTo…` and `create…Prospect` destinations. The skill notes that a workflow often sends one contact to several destinations, such as a sequence and a CRM export.